A memory, in Claude Managed Agents (beta), is an individual text document inside a memory store, the workspace-scoped persistent storage that survives across sessions. Each memory can be at most 100KB. It sits at a `path` within the store and has an ID of the form `mem_...`. The memories of a store are reached under `/v1/memory_stores/{memory_store_id}/memories`.